**I assumed one "AI-generated" notice in the footer would be enough for the S&P Global earnings preview. Is that right?**

No. The `earnings-preview-single` skill in the S&P Global plugin requires the text "Analysis is AI-generated — please confirm all outputs" in exactly three places, and it treats the report as incomplete without it. The first is a centered yellow banner immediately before the cover header. The second is a prominent yellow banner inside the page-footer div. The third is the first line of the appendix, before its table. The header and appendix use one class, and the footer uses another:

```html
<div class="ai-disclaimer">Analysis is AI-generated — please confirm all outputs</div>
<div class="footer-disclaimer">Analysis is AI-generated — please confirm all outputs</div>
```